`ReviewExpiryDays` sets the lifetime of review files (cases, summaries, notices and the customer's responses) in an Enterprise Frontier Safeguards (EFS) bucket, counted from when a file is written or replaced. This CloudFormation parameter defaults to 2555, roughly 7 years, and takes values from 1 to 9999. Choose a number at least 8 days above the time to respond to a case, since expiry happens even when a review is unfinished. A changed value also covers existing files, so a lower number can expire older files and remove earlier versions.